**Oldest first: how the organization list is ordered**

Oldest first is the order in which the Claude API's Compliance API returns the organizations under a parent organization. The first entry of the first page is the earliest-created organization, and the newest one is found at the end of the last page. This ordering, ascending by creation date, is the behavior of the List organizations endpoint, `GET /v1/compliance/organizations`, whose only query parameters are `limit` and `page`.